A marketing coordinator thinks outside counsel filed a declaration for the company's main brand, but her only evidence is a remark in a meeting. She isn't a lawyer and hasn't checked. When she runs `/ip-legal:portfolio --update`, the consequential-action gate of the portfolio skill (ip-legal plugin, Anthropic's claude-for-legal repository) asks whether she confirmed the filing. Since she hasn't, the gate says not to record it as filed yet, because a wrong record leaves the real deadline in place and the mark can still lapse.

It lists what to bring to the attorney:

- the asset ID
- the jurisdiction
- the deadline type
- what the IP management system shows
- what she believes was filed and when
- where that belief came from

For her, the last item is the meeting remark. The deadline becomes `filed` only after an explicit yes.